**Can I point the formio-angular-resources skill from the Form.io Claude plugin at a brand-new Angular workspace and have it generate all my resource modules?**

That isn't what it is described as doing, for two reasons. The skill expects an Angular workspace in which `AppModule` already has `FormioAppConfig` wired, so a blank workspace without that wiring doesn't meet its condition. Its scope is also one resource NgModule, which it adds, regenerates or repairs. The Form.io listing calls formio-angular-resources an "Angular-explicit extension sub-skill" of the Form.io skill library. Building an Angular application around a Form.io project with `@formio/angular` is a branch of a different skill in the plugin, formio-angular.